A long-haul truck driver wears a small sensor on his arm that tracks his blood sugar, keeps rough notes of what he eats at rest stops, and has a set of blood test results from the spring. He wants to know whether the diner breakfasts are doing him harm, but the three records sit apart and tell him little separately.

Levels is a service built to join those records. It connects a user's continuous glucose monitor (the wearable sensor), food logs and lab results. According to Levels' listing in the Claude marketplace, the purpose is to let the user see how their choices affect their metabolic health. For the driver, that means his readings, his meals and his test results are connected in one service. Levels also offers a connector that brings this data into Claude, where he can ask about it in plain language.